**A conversation between two analysts about Claude Enterprise data**

**Tomas:** Our enablement team asked which skills and connectors people have taken up. Can I get that programmatically?

**Renée:** Yes, from the Claude Enterprise Analytics API. It reports engagement, adoption, and cost data for a whole Claude Enterprise organization, across chat, projects, Claude Code, and more. You call it with an Analytics API key created in claude.ai. It has adoption breakdowns for skills and connectors, and also for classic projects and the new projects experience.

**Tomas:** They will want a headline number too.

**Renée:** Use the activity summaries. Those give daily, weekly, and monthly active users at the organization level, along with seat counts and pending invites.

**Tomas:** And to see who uses which product?

**Renée:** That is user activity, a set of daily metrics per user. For chat, you get conversations, messages, projects, files, and artifacts. For Claude Code, you get sessions, commits, pull requests, lines of code, and tool actions. There is also Chat and Cowork unified, which covers chat activity and Cowork sessions, and there are metrics for other Claude products.

**Tomas:** Is it also the place for what people wrote in those conversations?

**Renée:** No. Conversation content, individual user actions, and raw activity events are governance and auditing use cases, and the Compliance API is the one for those.

**Tomas:** The team lead does not write code. Does she need my script just to take a look?

**Renée:** Engagement and adoption data can be viewed in the product itself. Point her to the Analytics dashboard in claude.ai at https://claude.ai/analytics/activity.